**Keeping the latest messages verbatim through compaction**

*Compaction is working for my long chats, but I want the last exchange to stay exactly as written instead of being paraphrased. Which option does that?*

Pause after compaction, then put those turns back yourself. Threshold compaction (beta, header `compact-2026-01-12`) is the Claude API feature that summarizes older context into a `compaction` block at a token trigger. Add `"pause_after_compaction": True` to the edit that you pass to `client.beta.messages.create` in Python:

```python
context_management={
    "edits": [
        {
            "type": "compact_20260112",
            "trigger": {"type": "input_tokens", "value": 100000},
            "pause_after_compaction": True,
        }
    ]
}
```

When a response brings back a `compaction` block with a summary, build a new message list that opens with that block in an assistant message, reinsert the recent turns after it, and send another request to continue.